**Q: Our KMS key already has our first Anthropic organization's ID on it. To reuse it for a second organization, I figured that's enough, since it's been verified once. Right?**

That isn't enough. On Claude Platform and Claude Enterprise, a customer-managed encryption key (CMEK) that's shared between organizations carries each organization's Anthropic organization ID. Add the second organization's ID and keep the first one in place.

The ID is what ties a key to an organization. Depending on your key management service (KMS), it goes in a key policy condition, a label, or a tag. A key without the ID fails Anthropic's check when you click **Verify**, or **Add** on Claude Enterprise, so put the second ID on the key before that step.